**Q: Okay, I found the Instructions for Claude setting and now I'm staring at an empty box. What sort of thing is supposed to go in here?**

Four kinds of content suit Instructions for Claude, the account-wide setting that applies to all of your conversations:

- Your preferred approaches or methods
- Common terms or concepts you use
- Typical scenarios you encounter
- General communication instructions

A bookkeeper, for example, might explain the abbreviations she uses for her accounts, mention that she often asks for help drafting payment reminders, and say she prefers a short answer before any detail. Keep the content general, since Claude considers it in every chat. Details tied to one project go in that project's instructions.